**The `https://api.anthropic.com` audience on the AWS STS path**

`https://api.anthropic.com` is the audience that an AWS workload requests when it calls the STS `GetWebIdentityToken` API for Workload Identity Federation (WIF) with the Claude API. WIF lets the workload authenticate by exchanging an AWS-signed OIDC identity token. The token that STS returns is handed to the Anthropic SDK's federation credentials. In SDKs where the federation option accepts a token provider, each refresh makes the SDK call STS again, so the exchange uses a newly issued token.